**Q: A user of our app said that their own MCP servers stopped loading partway through a session. Our admin had just rolled out a config. Can my code detect that moment?**

Yes, provided that the config was a `managed-mcp.json` file and that your app runs version 0.3.326 or later of the Claude Agent SDK for TypeScript. That release added a warning for this situation. It comes as a `system/informational` message tagged `managed_mcp_arrived`, and it is sent when an administrator's `managed-mcp.json` arrives during a session and the user's own MCP (Model Context Protocol) servers stop loading. Watch the session's messages for that tag. When it appears, your app can tell the user that the administrator's file is the reason that their servers no longer load.